**Q: I've been scripting `quickdesign spy add` for a while and figure the numeric page ID is the safest thing to pass. Is that right?**

That's right. `quickdesign spy add`, which registers a brand in QuickDesign's Spy Brands ad library, takes one input, and the QuickDesign skill ranks the accepted forms in this order of preference:

1. A numeric Facebook page ID, such as `258418472728406`.
2. A Facebook page URL: `https://facebook.com/<slug>`, `fb.com/<slug>` or `m.facebook.com/...`.
3. A Meta Ad Library URL, which should be avoided for now.

The numeric ID is the most reliable because of what it bypasses. Given a page URL, QuickDesign's backend (the BFF, in the skill's terms) must run a Playwright probe to turn the slug into an ID. A numeric ID skips that probe entirely and goes straight to the Meta API.